Owen turned on Reduce Motion on his Mac because moving windows distract him. He likes the small animations in his terminal coding tool, though, since they show him that something is happening. After an update most of them have stopped, and he thinks the program has frozen.

Claude Code is following his system preference. Version 2.1.353 (December 18, 2026) changed most animations to hold still when the Mac's Reduce Motion setting is on. The change covered most animations, not all, so a few may still move.

He doesn't have to alter the Mac setting to get them back. Claude Code has its own option with a similar name. Owen opens the configuration and turns off "Reduce motion" there:

```text
/config
```

The animations then return.